**Claude in Slack?**

*My team basically lives in Slack all day, and getting people to open another tab is a losing battle. Is there a way to have Claude show up there? I don't know what the product is called, so my searches are going nowhere.*

Search for Claude Tag. Claude Tag is what you use to bring Claude into Slack. The name doesn't contain the word "Slack", which probably explains why it was hard to find. For an organization deploying Claude Enterprise, it's one of the integration options to consider alongside connectors, the integrations that link Claude to external tools such as Google Drive, GitHub and Microsoft 365. When the request is specifically "put Claude in Slack", Claude Tag is the answer.